**Exam question with model answer: who is calling the Claude API?**

*Question.* A language-tutoring company calls the Claude API from three places: (a) a grading job in a cluster whose platform has an identity provider, meaning a service that gives a workload a signed token saying what it is; (b) a rented server whose host offers no identity provider; (c) a macOS desktop app. For each, name the authentication method and say what you can about its identity or reach.

*Model answer.*

Start from the rule that no request to the Claude API goes without a credential. The credential is how the API learns who the caller is, whether a person or a service account in an organization.

(a) The cluster job should use **Workload Identity Federation**, the method for CI, servers, and clusters that have an identity provider. The job acts as a service account, which is an identity in the organization that has a name but is not a human being. Its access is confined to one workspace.

(b) The rented server should use a **Developer API key**. It is a server like the one in (a), so "it runs on a server" does not settle the matter. What separates the two cases is the identity provider, and this host has none.

(c) The desktop app should use **App Attest**, the method for iOS and macOS apps. It reaches Messages and token counting, in one workspace.

*Marking notes.* Deduct marks for giving (a) and (b) the same method, for describing the service account as a person, and for treating App Attest as iOS-only.